**How an MCP server controls the cost of webhook subscriptions**

An MCP server that POSTs events to client-provided URLs can limit how much state it carries by choosing how long each subscription lasts. Granting brief lifetimes means subscriptions can stay in memory and vanish once a client no longer renews them. Granting lengthy or unlimited lifetimes makes the server responsible for keeping them durable and cleaning them up. In the Model Context Protocol Events extension (SEP-3415, Final, created 2026-10-05), this lifetime, proposed by the client and decided by the server, is the subscription's TTL (time to live).